"Sign a member out everywhere" is an Admin API capability that Anthropic released in beta on November 5, 2026, for Claude Enterprise (claude.ai) organizations. It signed one member of the organization out of Claude everywhere. Membership was unaffected: the person stayed in the organization and was able to sign in again. Despite the word "everywhere", there were some things that the request did not end.